**Questions and Answers About the Orshot Connector for Claude**

*What is needed to begin?*
Orshot renders images, PDFs and videos from templates, and the connector works with an Orshot account. A user connects it, authorizes with that account, and then asks Claude to list their templates or render a first image.

*Is a credit card required?*
No credit card is needed. Orshot provides 100 free credits every month.

*Does the connector only create assets, or can it post them?*
It also handles social posting. Claude can draft, schedule and publish posts, and it can read back reach and engagement analytics. The tool list includes `orshot_discard_social_post` as well.

*How is the best time to post determined?*
Claude learns it from the user's own engagement data.

*Can content be produced on a recurring basis?*
Yes. Claude can build and run automation workflows that keep producing content on a schedule. A delete tool for workflows, `orshot_delete_workflow`, is among the connector's tools.

*Which tools relate to the account and to uploads?*
The account tool is `orshot_auth_status`. Upload tools come in two pairs by name: `orshot_create_upload_url` with `orshot_confirm_upload`, and `orshot_create_image_upload_url` with `orshot_confirm_image_upload`.

*What can be added or removed among brand assets and templates?*
For brand colors there is `orshot_add_brand_color`. Delete tools exist for brand audio, colors, fonts, images and videos. Others cover dynamic URLs, template folders and templates, with `orshot_delete_template` as the tool for the last of these.